Effort sweeps are side-by-side tests for the Claude API: a single prompt goes out once at each effort level, and the token counts and elapsed time are compared. Effort is the setting for how many tokens Claude spends on a response. Two occasions call for a sweep. One is adopting a Claude model, since each model is calibrated differently. The other is tuning a route in an application. Levels that the chosen model lacks are removed before the sweep starts.